**Only one of the pair was switched on**

An engineer at an elevator-maintenance firm is building a tool that condenses technicians' fault reports. He asked a colleague to prepare the Google Cloud project, and the colleague replied, "I turned on the Claude one." The engineer wonders whether that finishes the job.

It covers half. Claude Models on Google Cloud (Anthropic managed) needs two services on every project that calls it:

* `claude.googleapis.com` serves the API and defines the IAM permissions. Without it, calls fail.
* `anthropic-managed-claude.cloudpartnerservices.goog` is the Marketplace service, and it attributes the project's usage to the subscription.

The colleague, or anyone else with permission to enable services on the project, has to enable whichever is missing. This is done once per project, so the firm's test project needs both services enabled as well if it makes calls.